CorralData is a connector listed in the Claude marketplace. Once connected, it allows Claude to query a user's data, build dashboards, and manage boards and data apps, and all of this happens without leaving the conversation. The connector links Claude to the CorralData analytics platform, and its marketplace page offers an "Add to Claude" button.